# Thinking and effort on Claude Sonnet 5.6

Claude Sonnet 5.6 (model ID `claude-sonnet-5-6`) offers the best combination of speed and intelligence for well-scoped coding, agent, and enterprise workloads. Two settings on a Claude API request, effort and thinking, behave differently on it than on its predecessor, Claude Sonnet 5.5.

**Effort.** A request that sets no effort level runs at `medium` on Claude Sonnet 5.6. The same request on Claude Sonnet 5.5 runs at `high`. An application that depends on `high` has to set that level explicitly after the switch.

**Thinking.** Thinking is the reasoning that the model does as part of producing a response, and it is returned in `thinking` blocks. Claude Sonnet 5.6 runs every request with adaptive thinking, and there is no way to disable it. A developer can either leave the `thinking` field out (it is spelled `Thinking` in the C# and Go SDKs) or send the value explicitly:

```json
"thinking": {"type": "adaptive"}
```

On Claude Sonnet 5.5, this value turns thinking off:

```json
"thinking": {"type": "between_tools"}
```

Claude Sonnet 5.6 rejects it with a 400 error whose message begins `"thinking.type.between_tools" is not supported for this model.` The migration path for such code is adaptive thinking at `low` effort.

**What follows for responses.** Removing the rejected value stops the 400 error, but code written for thinking off can still break without any API error. A Claude Sonnet 5.6 response can open with `thinking` blocks, so the code that reads responses needs updating to handle them. Thinking also counts toward `max_tokens`, which the Java and PHP SDKs call `maxTokens` and the C# and Go SDKs call `MaxTokens`. A limit sized only for the visible answer now has to cover the thinking too.